**Q: New to MCP here. I keep seeing "elicitation" mentioned along with URL mode, enums and defaults. Which proposals are those?**

Those three topics match three Specification Enhancement Proposals (SEPs), the documents used to propose major changes to the Model Context Protocol (MCP). For defaults, read SEP-1034, which supports default values for all primitive types in elicitation schemas and was created on 2025-07-22. URL mode is SEP-1036, "URL Mode Elicitation for secure out-of-band interactions", created the same day. Enums are covered by SEP-1330, "Elicitation Enum Schema Improvements and Standards Compliance", created on 2025-08-11.

All three are Standards Track proposals with status Final, which means they were finalized with a complete reference implementation.